**Q: We set a default workspace for our whole PHP client, since the API key isn't tied to a single one. A few Claude API calls must go to another workspace. Which value takes priority?**

The value on the call does. For a key that isn't scoped to one workspace, the Claude API PHP SDK offers two routes: pass `workspaceID:` on each `create()` call, or set the `anthropic-workspace-id` header for the whole client with a middleware, a function that can modify each request. They combine well, because `workspaceID:` on a call wins over the middleware's header.

```php
$message = $client->messages->create(
    model: 'claude-opus-5-6',
    maxTokens: 1024,
    messages: [['role' => 'user', 'content' => 'Hello']],
    workspaceID: 'wrkspc_...',
);
```

The middleware's header also reaches the tool runner and the Managed Agents methods, so it serves as the client-wide default.